Pressure is building at a freelance marketplace to switch its Claude assistant's internal tools back on. The old private link was shut down after odd activity on its host between Friday night and Saturday noon, and a replacement is ready to launch.

One step remains in the breach response for MCP tunnels on Claude Platform (research preview), which connect Claude to MCP (Model Context Protocol) servers: review the logs before restoring service. Three sets need inspecting, namely those of the proxy, those of cloudflared, and those of the MCP servers. The proxy and cloudflared are components of the tunnel stack that the marketplace runs itself. The period to cover is the window of suspected compromise, here Friday night to Saturday noon. The new, re-provisioned tunnel goes online after that inspection, not before it.